**Q: Mixed fleet, some Windows. Separate helper script for those machines in Claude Desktop on 3P?**

Yes, from version 2.2553.0. Set `inferenceCredentialHelperWindows` ("Helper script (Windows)" in the app), a string, to the full path of the script that Windows devices should run. Those devices then run it instead of the credential helper script in `inferenceCredentialHelper`. With the Windows key unset, the `inferenceCredentialHelper` script runs on every platform. In Claude Desktop on 3P (third-party mode), a value from a bootstrap server needs the user's approval unless machine-scoped device management set that server's address, and `trustBootstrapDelivery` overrides that default. An MDM profile, the local configuration file or the Enterprise Admin Console needs no approval.